The multi-agent-swarm plugin is cited as a real-world example by the plugin-settings skill in the plugin-dev plugin (anthropics/claude-plugins-official). Its hook `agent-stop-notification.sh` first checks whether `.claude/multi-agent-swarm.local.md` exists and exits quickly if it does not. It then parses the YAML frontmatter for `coordinator_session`, `agent_name` and `enabled`, and sends notifications to the coordinator if enabled. Switching `enabled: true/false` in the file allows quick activation or deactivation.

```markdown
---
agent_name: auth-implementation
task_number: 3.5
pr_number: 1234
coordinator_session: team-leader
enabled: true
dependencies: ["Task 3.4"]
additional_instructions: Use JWT tokens, not sessions
---
```